Git for Windows is needed on a Windows device running Claude Desktop on third-party (3P) whenever a hook command is written for Bash. This matters for organizations whose Windows devices have hooks in plugins or in Claude Code managed settings. Administrators should check for such hooks as part of preparing Windows devices before the rollout.